**Claude for Teachers and HIPAA configuration**

Claude for Teachers school and district organizations don't have access to HIPAA configuration. As a result, no HIPAA option appears for them under Organization settings > Data and privacy. These organizations handle student data under two other agreements, the K-12 Terms of Service and the K-12 Data Processing Agreement, with FERPA-configured protections.